A Palmate user who wants something altered in a bot or project can ask Palmate for it from within Claude. Such a request is known as a change request, and it is one of the activities that the Palmate plugin in the Claude marketplace supports, alongside reading chatbot data and running WhatsApp campaigns. The plugin's command for making the request is this one:

```
/change-request
```